An IT administrator at a pharmaceutical research site is writing an internal note on letting staff search scientific figure templates from Claude. She has the basics down: the BioRender integration relies on Claude's remote connectors, it is open to BioRender users with an active account, users log in with their BioRender credentials, and some workplaces need an admin to turn BioRender on first. Her manager wants more depth on who gets access and how the connection works technically, and she has been guessing at search terms to find it.

BioRender's MCP Server Documentation is the place to look. It holds more details on accessing the BioRender integration with Claude, and it also holds the integration's technical details. She can take both the access questions and the technical ones to that one reference and link it from her note.